**The request comes back before the user is done**

Oluwaseun's MCP server sends people to a web page to connect their accounting software. Sometimes the client repeats the tool call while the person is still typing in the browser, and he is unsure how to answer.

He is using URL mode elicitation in the Model Context Protocol (specification 2026-07-28), where the interaction happens out of band, away from the client. When the client retries the original request, the server works out whether that interaction has completed. It can decide from `requestState`, a value it sent with its earlier response and the client echoes back, or from its own stored state.

Two replies are available. If the connection is finished, the server returns the final result. Otherwise it can respond with another `InputRequiredResult`, the response saying input is still needed; it may also block until the request is fulfilled. URL mode may change in later revisions.